Daniel keeps project instructions and tool configuration for his AI coding assistant checked into a game engine repository. He is adding the assistant to CI and wonders whether those files will be picked up there or ignored.

They will be read if they are in the working directory. Running the Claude Code Base Action (anthropics/claude-code-base-action) in a directory is equivalent to running Claude Code in that directory. Claude reads project-level configuration such as `.claude/`, `CLAUDE.md` and `.mcp.json` from the working directory, and the action's own setup steps run from there too.

The same behavior carries a warning. The action enforces no trust boundaries itself, so whatever configuration is in that directory is what Claude reads. The README makes the caller responsible for ensuring that the directory is trusted, so Daniel should check what his workflow places there before the step runs.